**Sample data for checking SQL written by Claude**

To see whether a query generated by Claude returns the right rows, there has to be real data to run it on. The Claude Cookbook text-to-SQL notebook prepares five employee records spread across Sales, Engineering and Marketing, each with an ID, name, department and salary. In Python, it connects to (or creates) a SQLite file, defines the table with `CREATE TABLE IF NOT EXISTS employees`, loads all records in one call and commits them. The file is named `test_db.db`.

```python
conn = sqlite3.connect("test_db.db")
cursor = conn.cursor()
cursor.execute("""
CREATE TABLE IF NOT EXISTS employees (
    id INTEGER PRIMARY KEY, name TEXT, department TEXT, salary INTEGER
)
""")
sample_data = [
    (1, "John Doe", "Sales", 50000),
    (2, "Jane Smith", "Engineering", 75000),
    (3, "Mike Johnson", "Sales", 60000),
    (4, "Emily Brown", "Engineering", 80000),
    (5, "David Lee", "Marketing", 55000),
]
cursor.executemany("INSERT INTO employees VALUES (?, ?, ?, ?)", sample_data)
conn.commit()
```